A container that may be stopped at any moment will copy an airline caterer's past Claude events into a database. The developer must decide when to write down how far it got.

For the Compliance API Activity Feed, a backfill loop moves toward older activities using `has_more` and the `last_id` cursor. It begins at the stored cursor, or omits `after_id` to start from the beginning, then requests `after_id=<last_id>` until `has_more` is `false`:

```text
cursor = stored_cursor
loop:
  if cursor is not null:
    page = GET /v1/compliance/activities?after_id={cursor}&limit=100
  else:
    page = GET /v1/compliance/activities?limit=100
  store(page.data)
  if page.last_id is not null:
    cursor = page.last_id
  if not page.has_more: break
persist(cursor)
```

Rows are stored first and the cursor moves second. The final `last_id` is persisted only after every page it covers is stored, so an interrupted run resumes from the earlier saved cursor, which remains valid.